**Q: Does Claude Fable 5.2 turn on fast mode by itself? I don't want surprise pricing after leaving Claude Opus 4.8.**

Fast mode is opt-in, so Messages API requests that omit `speed` need no change. The case to search for is a leftover `speed: "fast"`. On Claude Opus 4.8, which has no fast mode, that setting returns an error. On Claude Fable 5.2 the same request can run in fast mode and is charged at fast mode prices. Delete `speed` if you don't want that.

If you do want it, what to send depends on the platform, and you should re-baseline cost. In Claude Managed Agents, remove `speed: "fast"`.

One trap during a gradual rollout: any request that still goes to Claude Opus 4.8, a retry for example, must not include `speed`.